**Two Java SDK puzzles: there's no exception class for a 402 from the Claude API, and `e.type()` won't compare the way I expect.**

For the first, catch the broader `AnthropicServiceException` from `com.anthropic.errors` and compare its `statusCode()`. That approach works for any status without a dedicated class, including 402, the `billing_error` that signals a problem with billing or payment information.

```java
try {
    // Claude API call
} catch (AnthropicServiceException e) {
    if (e.statusCode() == 402) {
        // check payment details
    }
}
```

For the second, `type()` returns an `Optional`, so you are comparing the wrapper and need to get at the value inside it. `errorCode()` also returns an `Optional`. Handle the empty case there, because only some errors carry an error code.